**Q: Is the agent ID that Claude Code sends to my gateway stable? I assumed the same subagent always gets the same ID.**

That holds for only one kind of agent. Claude Code generates a fresh subagent ID each time it spawns a subagent, so the `x-claude-code-agent-id` header carries a new value for each spawn. Treat a subagent's ID as identifying that particular spawn. Teammate agents work differently. These are the named members of an agent team, and they reuse a stable, name-based ID across reconnections. An LLM gateway can therefore follow a teammate by its ID after it reconnects, but it can't use the ID to match separate spawns of an ordinary subagent.